Can a Claude request submitted as part of a batch inference job on Amazon Bedrock be continued with a token after it stops? No: the job's requests neither receive a resumption token nor can supply one. The rule covers `bedrock-runtime` and `bedrock-mantle`, and it is a limit of the Resumable Messages beta on that platform. Message threads offer no alternative there, because Amazon Bedrock doesn't provide them with or without Resumable Messages.